**Selectivity and species cross-reactivity controls for PD-L1 designs**

Users of the binder-gauntlet PD-L1 sample (anthropics/life-sciences) who want to examine species cross-reactivity, the gauntlet's A6, add the mouse and cynomolgus PD-L1 IgV domains from UniProt to the reference panel. The method is the same one used for the panel's optional counter-target, where the domain boundaries are picked from the entry's annotation. That counter-target, a paralogue of PD-L1, is the human PD-L2 IgV domain from UniProt Q9BQ51.